The callback route of a bakery's cake-ordering site grabs `code` from the URL and forwards it immediately. A reviewer notices two other parameters in the request that the handler never reads.

Those parameters belong to Step 2 of Sign in with Claude, a Beta Service. Once a customer signs in to Claude and approves the app, `auth.claude.com` redirects the browser with the code, `state`, and `iss`, and the browser carries them to your back end:

```text
https://app.example.com/claude/callback?code=AUTH_CODE&iss=https%3A%2F%2Fidentity.anthropic.com%2Fusers&state=RANDOM_STATE
```

Check both before Step 3 sends the code onward. `state` must match the random value stored in this browser's own session in Step 1. `iss` names the sign-in's issuer and, URL-decoded, must be exactly `https://identity.anthropic.com/users`. If either is missing or wrong, stop and redirect to an error page.